The pass/fail eval score for a ski resort's Claude-powered snow-report writer wobbles too much to trust, and its developer assumes the only cure is writing more cases. The eval hill-climbing workflow (`/claude-api hillclimb`), which improves a Claude app round by round against a fixed eval, offers her two knobs. One is n, the number of test cases, meaning the held-out cases whose score gets reported. The other is reps, the number of times each prompt is run.

For a binary pass rate, the half-width of the 95% confidence interval is roughly `1/sqrt(n·reps)`. Only the product matters in that approximation, so 100 cases at one rep and 25 cases at four reps both land near ±10 points. She can raise either knob. Reps shrink only the noise that each repetition actually re-samples.